**There's only one key in our JWKS, so there's nothing to disambiguate. Is `kid` still needed for Claude Platform OAuth?**

Yes, in both places. Claude Platform OAuth (beta) requires every signing key in your JWKS (the key set that holds your issuer's keys) to have a `kid`, its key ID. A signing key without one makes the whole set unusable, and no exception is made for a set of one.

The client assertion, the JWT that authenticates your app to `auth.claude.com`, must also carry a `kid` in its header that names a key in that JWKS. One more check applies if the key declares an `alg`: it must be the algorithm that signed the assertion. A key declaring `ES256`, for instance, goes with an assertion signed using `ES256`.